Any audio file will work in the Claude Cookbook's April 10, 2024 Python notebook that transcribes with Deepgram and prepares interview questions with Claude, provided it can be fetched from a URL. Someone without a hosted recording of their own can leave the `AUDIO_FILE_URL` variable at its preset value. That preset points to an example file supplied by Deepgram: `https://static.deepgram.com/examples/nasa-spacewalk-interview.wav`.